**Laying out files before creating a Skill**

Before uploading a Skill to the Claude API, gather everything under one top-level directory, because files spread across several top-level directories do not meet the upload requirement. At the root of that single directory there has to be a file named SKILL.md. Both conditions apply to the files sent in the `files[]` parameter when calling `POST /v1/skills`, the Create Skill endpoint.